When a company's knowledge and judgment were never written down, connecting Claude to a document store such as Google Drive does not address the problem; the work is to capture what people carry in their heads. That argument comes from Tribe AI's CEO, Jaclyn Rice Nelson, who told Anthropic that many enterprises are in this undocumented state.